A startup making a podcast transcript summarizer wants to try encrypting its Claude data with its own AWS key. The engineer's plan is to link a throwaway key to the production workspace today and swap in the real one next week.

That plan doesn't work on Claude Platform. Attaching a customer-managed encryption key (CMEK) to a workspace can't be undone: the key can't be removed from the workspace, and it can't be replaced with another. Production would keep the throwaway key, and deleting that key would leave Anthropic unable to recover the data it protects.

The engineer should create the AWS KMS key meant for long-term use, add it under **Encryption keys** on the Claude Console's Data retention page, and click **Verify** to see **Connected**. Only then should she select the intended workspace, choose the key, and click **Save** and **Confirm**.